The bucket policy and the S3 Inventory configurations of a self-built Amazon S3 bucket for Enterprise Frontier Safeguards (beta) customer-owned storage are both copied from the CloudFormation template, and both need your own review. **Test setup**, the check in the Claude Console's **Connect storage** dialog, looks at only two statements in the bucket policy, the ones that refuse other setups' roles. It doesn't check the S3 Inventory configurations. Compare the rest of the policy and the inventory settings with the template yourself.